**Q: I came across `skills/clinical-trial-protocol` in Anthropic's healthcare repo on GitHub. What does it actually do?**

It is the Clinical Trial Protocol skill, part of the Claude for Healthcare plugin in anthropics/healthcare. It is a Claude Code skill that generates clinical trial protocols for medical devices or drugs (phase 2 or 3). It bases each protocol on NIH/FDA guidelines and on research into similar trials. What it produces is preliminary only: the skill's README states that its output does not constitute official FDA or IRB determination or approval. The plugin as a whole is experimental, is not validated for clinical use and is not a medical device. It installs with:

```
/plugin marketplace add anthropics/healthcare
/plugin install healthcare@healthcare
```